Ivana Aziz builds an internal tool on the Agent SDK. Now and then a request falls back from streaming to a single non-streaming call, times out and gets sent again, and her app has no sign that anything is still alive. Two changes in Claude Code 2.1.285 help her.

The `CLAUDE_CODE_NONSTREAMING_TIMEOUT_RETRIES` environment variable caps how many times a timed-out non-streaming fallback request is re-sent, so she can bound the repeats.

For liveness, the release sends a `ping` stream event every 30 seconds during such a fallback request. That happens only with partial messages turned on, and only on the Anthropic API, Claude Platform on AWS and gateways. Her app can treat each `ping` as proof the request is still running.